Jonas is a Microsoft Entra Global Administrator facing a consent screen for an app that the marketing team requested so Claude can search their work accounts. Before he approves it for the tenant, he wants to know what the first few short permission names mean.

The app is Claude's Microsoft 365 connector. During authentication it requests five basic access permissions:

- `User.Read`: sign in and read user profile
- `openid`: sign in with organizational account
- `offline_access`: maintain access to data
- `email`: view email address
- `profile`: view basic profile information

The `email` permission covers viewing the address; reading messages is requested separately through Outlook permissions such as `Mail.Read`. All of them are delegated permissions, so Claude acts on behalf of each individual user and reaches only data that user may already view in Microsoft 365.